Anthropic checks the public IP address of each covered request, so the addresses worth listing are the ones where traffic exits your network. Internal ranges like `10.0.0.0/8` are private and don't qualify. You may write what you list in IPv4 or IPv6, either as one address (`203.0.113.5`) or in CIDR notation (`203.0.113.0/24` or `2001:db8::/32`). These are the entry rules of IP allowlisting, a beta feature available to Claude Platform and Claude Enterprise organizations.